The night before a film festival, an agent moves a screening in `schedule.md` and its edit call reports success. A coordinator had changed the same file in the Console seconds earlier, and soon the agent's move has vanished.

This is how conflicts resolve on self-hosted Claude Managed Agents (beta). The schedule lives in a memory store held by Anthropic, and the SDK's `EnvironmentWorker` syncs a local copy at intervals, 15 s by default. When the agent changes a file that also changed remotely since the last sync, the store wins: at the next sync the worker keeps the store's version, overwrites the local file and logs a warning.

`write` and `edit` still succeed, and no error reaches the agent, so a successful call doesn't prove that the change lasted. The warning appears in the worker's logs. To recover, the agent re-reads the file and applies its change again.